**Stopping a Claude Message Batch submitted by mistake**

*Oops: I just kicked off a Claude API Message Batch from Ruby with the wrong prompt in every request. Can I call it off, or must I wait for the whole thing to run?*

You can cancel it. The Claude API Ruby SDK has a `cancel` method on the batches resource, and it takes the batch's ID:

```ruby
client.messages.batches.cancel(batch.id)
```

`batch.id` comes from the object that `client.messages.batches.create` returned. If your script didn't keep it, list your batches with `client.messages.batches.list.auto_paging_each` to find the one you want. Code that reads batch results should also handle `:canceled`, which is one of the four result types along with `:succeeded`, `:errored` and `:expired`.